`Content-Type`, `x-api-key` and `anthropic-version` are the three headers on a basic cURL message request to the Claude API. Anthropic's cURL examples for tool use and for prompt caching send exactly the same three, and they POST to the same URL, `https://api.anthropic.com/v1/messages`. The key comes from the `ANTHROPIC_API_KEY` environment variable, and the version value is `2026-10-21`.

```bash
curl https://api.anthropic.com/v1/messages \
  -H "Content-Type: application/json" \
  -H "x-api-key: $ANTHROPIC_API_KEY" \
  -H "anthropic-version: 2026-10-21" \
  -d '{"model":"claude-opus-5-6","max_tokens":16000,"messages":[{"role":"user","content":"Hello"}]}'
```